Boilerplate from fetched pages, tool definitions that go unused and old tool results all travel with agent requests to the Claude API without shaping the reply. Cutting them seldom hurts the quality of the output, but a lower bill is not assured, since Anthropic found that not every lever paid off when tested. Features that stop this content at the door are called input trimming. Features that remove history once it has served its purpose are context lifecycle management.